**Keeping people off the critical path during the build**

When many Claude Code sessions run in parallel during implementation, a prompt that waits for someone's approval places that person on the critical path of every one of them. Hooks in the build phase should therefore avoid asking a human to sign off. Claude Academy's AI-native SDLC playbook assigns any hook that requests human approval to a later point in the lifecycle, alongside the gates of Stage 5: Deploy.